When Claude is connected to a customer relationship management (CRM) system, three practical questions are who maintains the link, how it authenticates, and whose permissions apply. For the Pipedrive CRM, the Claude marketplace listing answers all three: Pipedrive builds and maintains it, authentication is through secure OAuth, and a user's existing permissions are respected while Claude works with live records. These claims describe the official Pipedrive connector.